**Q: I'm tired of regexing JSON out of model replies and wrapping everything in try/except for decode errors. Is there a cleaner way with Claude in Python?**

Use structured outputs in the Anthropic Python SDK. Define the shape you want as a Pydantic model and pass it to `client.messages.parse()`. Claude's response is guaranteed to validate against that schema and arrives as a typed Python object, so regex parsing, JSON decode errors and defensive `isinstance` checks go away. This example, adapted from the Claude Cookbook knowledge graph guide, assumes `prompt` holds your request:

```python
import anthropic
from pydantic import BaseModel

client = anthropic.Anthropic()

class Relation(BaseModel):
    source: str
    predicate: str
    target: str

response = client.messages.parse(
    model="claude-haiku-5-5",
    max_tokens=4096,
    messages=[{"role": "user", "content": prompt}],
    output_format=Relation,
)
relation = response.parsed_output
```